**Q: We need to cut latency on our Claude API app. Isn't swapping to a smaller model the obvious first move?**

It should come later. How much the model reasons and which model does the reasoning together set your application's intelligence ceiling, meaning the hardest problem it can still handle. A lower effort setting or a smaller model may pass every task in your eval and still fail a harder request that shows up later. Start with the levers that leave the model alone, such as prompt caching, fewer round trips, and shorter answers. Change effort or model after those. Fast mode is the exception, because it serves the same Opus 5.5, only faster, at two times the standard price.